Wei is a freelancer who works in several client repositories. Last week he wrote a good prompt about pagination in one of them, and now he wants it in another. Pressing `Up` recalls past sessions of the same project, so it doesn't lead him there.

Reverse history search does. In Claude Code's classic renderer, as opposed to fullscreen rendering, `Ctrl+R` starts an inline search that always covers prompts from all projects. Wei presses `Ctrl+R` and types "pagination", and the current match appears in the prompt input. If it isn't the one he wants, each further `Ctrl+R` cycles to an older match.

These steps apply to the classic renderer only. In fullscreen rendering, `Ctrl+R` opens a search dialog instead.